In a Claude Code cloud session, Claude can check which claude.ai connectors are installed. It gets that list from the built-in tool called `ListConnectors`. The tool is offered in cloud sessions only, which means Claude can't call it from a session that runs locally on your machine.